"Testing Upgrade" in the Zoom plugin's SDK Upgrade Guide (partner-built Zoom plugin, Anthropic's knowledge-work-plugins repository) sets out a routine for checking a new Zoom SDK version. It creates an upgrade branch, installs the latest package and runs the test suite:

```bash
git checkout -b sdk-upgrade-v3
npm install @zoom/meetingsdk@latest
npm test
```

Manual checks follow: joining a meeting, audio and video functionality, screen sharing, recording if the app uses it, and custom UI features. The branch name `sdk-upgrade-v3` is an example.